**Q: Our gateway is Rust and our admin panel is PHP. Can both stream Claude's tool-calling replies through the SDK tool runner?**

Neither can, for different reasons. The tool runner is the beta SDK helper that executes your tools and manages the conversation with Claude automatically.

- **PHP:** the SDK has a tool runner, created with `$client->beta->messages->toolRunner(...)`, but streaming is not currently available with it. You can still iterate the runner with `foreach` and receive one message per iteration.
- **Rust:** the SDK has no tool runner at all, streaming or otherwise. Rust code uses the manual loop, in which your own code handles tool calls, tool results and conversation management.

Streaming through a tool runner is available in the Python, TypeScript, C#, Go, Java and Ruby SDKs, where each turn arrives as a stream of events.